**`tool_use_id` on two different blocks**

`tool_use_id` links a result block to the block it answers. In programmatic tool calling on the Claude API (code execution tool `code_execution_20260120` or later), the field appears in two places with different targets.

| Result block | Sent by | `tool_use_id` matches the `id` of | Example |
|---|---|---|---|
| `tool_result` | Your client | The programmatic `tool_use` block | `toolu_def456` |
| `code_execution_tool_result` | The API | The code execution `server_tool_use` block | `srvtoolu_abc123` |

The first pairing covers one call that the code made to your tool. The second covers the code execution run as a whole.